**Q: My director only reads the top of any report. What will she see in the executive summary that the performance-report skill in Anthropic's Marketing plugin writes?**

She will see three short elements. The skill, part of the knowledge-work-plugins GitHub repository, opens the report with an Executive Summary containing a 2-3 sentence overview of performance in the period. Alongside that comes a headline metric with its trend direction, stated as up, down or flat versus the prior period. The summary finishes with one key win and one area of concern. Longer lists of wins and weak performers appear further down, in the What Worked and What Needs Improvement sections.